**Worked example: three findings from policy-diff reach gap-surfacer**

The regulatory-legal (Regulatory Counsel) plugin in Anthropic's claude-for-legal repository compares new regulations against a policy library with its policy-diff skill. A gap is a requirement that a policy does not fully meet, and the gap-surfacer skill tracks each one in `gap-tracker.yaml`. Suppose policy-diff reports three findings and gap-surfacer's ingest mode (Mode 1) handles them.

*Finding one repeats a requirement already logged against the same policy.* The skill tells Claude to de-duplicate: an identical requirement paired with an identical policy is a single gap, so nothing is counted twice.

*Finding two is new, and its owner has `owner_slack` set.* Claude appends the gap. If Slack MCP is available, Claude shows the user this message, waits for an explicit yes, and only then sends it as a direct message:

```
📋 New compliance gap assigned to you

Gap: [GAP-ID] — [requirement, one sentence]
Regulation: [name + link]
Policy affected: [policy name or "new policy needed"]
Due: [reg effective date]

View full gap tracker: /regulatory-legal:gaps
```

After sending, Claude sets `notified: true` on the tracker entry. Without Slack MCP, the status report instead records that the notification did not go out and flags it for manual follow-up.

*Finding three is new, but the policy library names nobody for the affected policy.* The gap is still logged, as `owner: [unassigned]`, and the output tells the user how many gaps arrived without an owner and that filling in the Owner column of the policy library will route them.